**Shift+Enter newlines, a silent bell and clipboard access in Claude Code**

Three terminal adjustments for Claude Code come from a single command. Users of VS Code, Cursor, Devin Desktop, Alacritty or Zed get a keybinding that makes Shift+Enter insert a newline. Apple Terminal users have the audible bell switched off rather than receiving that keybinding. iTerm2 users have clipboard access enabled, which lets `/copy` work. The command behind all three is `/terminal-setup`.